Every morning Priya, a site reliability engineer, loads her SSH key into an agent and then runs Git all day without thinking about it. When she asks Claude Code to run `git fetch` on her infrastructure repository, authentication fails, even though the Git host is already allowed.

Her agent is out of reach. With Bash sandboxing on, Claude Code runs Claude's shell commands in a sandbox, and that sandbox blocks the SSH agent's socket by default. Sandboxed Git commands over SSH therefore need a key file instead of the agent.

In Claude Code v2.1.341 and later, most of `~/.ssh` is also hidden by default. Priya adds the key file and any `~/.ssh/config` file to `sandbox.filesystem.allowRead` in `~/.claude/settings.json`, accepting that any sandboxed command can then read the key.